Two developers of a tax-deduction finder disagree. One believes that showing friendly "here's what I checked" notes means giving up Claude's thinking between lookups. The other believes the notes are that thinking.

Neither is right, because two features share the space between tool calls. Interleaved thinking is reasoning that Claude does between calls. Progress updates are short notes for the person watching the agent, and they are not reasoning. A response can have interleaved thinking, progress updates, or both, so nothing is traded away.

On the Messages API with a supported model such as Claude Opus 5.6, setting `thinking.display` to `"updates"` fills in the progress update blocks and leaves the reasoning blocks empty. The app can then show every thinking block that has text as its status line. This setting is in beta and requires `thinking-display-updates-2026-08-18` on each request.